**Q: Wouldn't shipping `error` to production be the quickest way to flush out our bad history edits? Loud failures get fixed.**

It would fail real users' requests. Preserved thinking, on models such as Claude Opus 5.5 and Claude Haiku 5.5, invalidates a `thinking` block when anything sent before it has changed. The enforcement field decides the consequence: `error` fails the request, and `drop_block` discards the reasoning after the edit. Every request that carries the field is opted into enforcement. Once it's in production code, each conversation your harness already breaks starts failing (with `error`) or losing its reasoning (with `drop_block`) at once. Find the edits on replayed test requests, land the fixes for them, and keep the field out of production code until then.